A cleanup step that strips hidden characters from Claude API responses is not something a developer has to write on account of Claude's marking of AI-generated text. On supported Claude models, the mark arrives without hidden characters and without extra tokens, so there is no inserted material for a parser or display layer to deal with. Response handling needs no modification for it. The mark that behaves this way is called Anthropic's text watermark.